**Comparing the benchmark ranges in the dcf-model skill**

The dcf-model skill in the model-builder plugin of Anthropic's financial-services repository gives Claude reference ranges for building discounted cash flow valuations. The ranges are measured against different bases, so they are not interchangeable.

| Item | Range | Measured as |
|---|---|---|
| Bear case (conservative) | e.g., 8-12% | revenue growth |
| Base case (most likely) | e.g., 12-16% | revenue growth |
| Bull case (optimistic) | e.g., 16-20% | revenue growth |
| Sales & Marketing | typically 15-40% | share of revenue |
| Research & Development | typically 10-30% | share of revenue |
| General & Administrative | typically 8-15% | share of revenue |
| Maintenance CapEx | about 2-3% | share of revenue |
| Growth CapEx | additional 2-5% | share of revenue |
| Change in net working capital | typically -2% to +2% | share of revenue change |
| WACC, large-cap stable | 7-9% | discount rate |
| WACC, growth | 9-12% | discount rate |
| WACC, high growth or high risk | 12-15% | discount rate |

WACC is the weighted average cost of capital, and CapEx is capital expenditure.

Conditions attach to several rows. Growth varies by year: it is higher in years 1-2 because of near-term visibility, moderates gradually toward the industry average in years 3-4 and nears the terminal rate from year 5. Sales & Marketing depends on the business model, the research range applies to technology companies, and General & Administrative shows leverage as a company scales.

Maintenance CapEx sustains current operations, whereas growth CapEx supports expansion, and the total should align with the company's growth strategy. For working capital, a negative figure is a release and a source of cash, while a positive figure is a build and a use of cash.